**Q: I manage a team with several recent hires. My understanding is that Anthropic pitches Agent Skills partly as a way to pass company know-how to new people. Have I got that right?**

Yes. Anthropic presents Agent Skills, which are reusable capabilities for Claude built from files and folders, as a way to package a company's procedures, best practices and institutional knowledge. It names two results. One is that teams work consistently, and the other is that "new members get expert-level results from day one." Those outcomes are Anthropic's own claims about the feature. The mechanism is that the organization's knowledge goes into a skill, and Claude, according to Anthropic, applies it automatically for consistent results across the team.